**Q: First time using Zoom's speech-to-text here. If I just want one recording transcribed right away, what do I have to send, and what will come back?**

Call the synchronous endpoint of Zoom AI Services Scribe, `POST /aiservices/scribe/transcribe`. The Zoom plugin's Scribe API reference shows two required top-level fields: `file` and `config`. The `config` field holds transcription options such as `language` and `output_format`. Four keys come back in the response: `request_id`, `duration_sec`, `model` and `result`. This differs from submitting a batch job with `POST /aiservices/scribe/jobs`, which needs `input`, `output` and `config` and returns `job_id`, `state` and `submitted_at`.